**New to project tags. The update call asks for a project ID. Can the tag API look it up, and what does one look like?**

You have to bring the ID yourself, because the project tag endpoints in the Claude Enterprise Admin API (beta) don't list projects. The prefix depends on the kind of claude.ai project: classic projects have IDs starting with `claude_proj_`, and projects in the new projects experience have IDs starting with `chan_`. Both go in the same position, shown here as the first argument in the Python SDK:

```python
import anthropic

client = anthropic.Anthropic()

client.beta.organization.apps.projects.tags.retrieve(
    "claude_proj_01KGp4eZNug9ri4kE35RSppq"
)
```

For a newer project, put its `chan_` ID where the `claude_proj_` ID stands.